**About 30 days without organization use**

If roughly 30 days pass since anyone used Claude Desktop on a device while signed in to a given organization, the next time the app starts it stops blocking other accounts for that organization. Nobody has to change a setting or delete a file. The count runs from the last signed-in use on that device. The restriction that lapses is the one an administrator turns on in the Enterprise Admin Console with **Block other accounts after a member signs in**.